**Our old Zoom integration pages through results with `page_number`. A colleague says that's on its way out and we should switch to a token. True?**

Your colleague is correct. For pagination in the Zoom REST API, `page_number` is legacy and is being phased out, and `next_page_token` is the recommended approach. The Zoom plugin's `build-zoom-rest-api-app` skill puts the rule briefly: use `next_page_token`, not `page_number`. New code should start with the token, and an older integration like yours is a candidate for moving over. The skill covers pagination pitfalls in its troubleshooting file, `troubleshooting/common-issues.md`.